A capped lookback window, output limited to CSV downloads, and no access to chat, file, or project content together describe the audit log export in claude.ai, found on the Data and privacy page. Software that consumes organization records continually runs into each of those limits. For that kind of ongoing programmatic work, the broader feature to standardize on is Anthropic's Compliance API.